One product covers both data enrichment and sales engagement in the connector list of Anthropic's sales plugin: Apollo is an included server in each of those two categories. In the second of them it is joined by Outreach, also included, while Salesloft appears as another option. That category's placeholder in the knowledge-work-plugins repository's shared naming is `~~sales engagement`.